A mismatch between new AI capabilities and the traditional incentives and timelines of software development prompted an experienced engineer to start a company in December 2022. The engineer was Nicole Hedley and the company was Headstart, whose work is helping companies implement AI effectively so their development goes faster. In Anthropic's case study on Headstart, Hedley recalls: "I started it by taking on projects I knew I could complete. And then all of a sudden, I could complete a lot more."